Sign-in codes are the one-time codes that websites request during login, and Claude's built-in browser in Claude Desktop can collect them through a secure sign-in form. Claude shows the form, the user types the code, and the form is designed to keep that typed code out of the chat. On some sites the user has to type the code themselves. Before entering or approving any code, the user should check the site named on the form and confirm that they asked for the code. Some organizations don't have sign-in codes.